# Glossary: terms in WIF federation rule management

These entries cover Workload Identity Federation (WIF) on Claude Platform as managed through the Admin API under `https://api.anthropic.com/v1/organizations/`.

**Federation rule.** The resource with an `fdrl_...` ID that joins one issuer to one service account. When a JWT from the issuer meets the rule's conditions, it can mint a token that acts as the account.

**`issuer_id`.** The `fdis_...` ID of the OIDC identity provider whose JWTs the rule considers.

**`match`.** The conditions a JWT has to satisfy, such as a `subject_prefix` or required `claims`.

**`target`.** The service account (`svac_...`) that the minted token acts as.

**`workspace_id` and `applies_to_all_workspaces`.** A create request needs one of the two: a `workspace_id` that enables the rule in that workspace, or `applies_to_all_workspaces: true`.

**Workspaces subresource.** The path `/v1/organizations/federation_rules/{rule_id}/workspaces`. `GET` shows where the rule can mint tokens, `POST` adds a workspace, and `DELETE` on `.../workspaces/{workspace_id}` removes one.

**Name.** A string of 1 to 255 characters matching `^[a-z0-9-]+$`, for example `gha-deploy`. Two rules in one organization cannot share a name, but uniqueness is checked per resource type, so a rule and a service account may.

**`next_page`.** The cursor that accompanies a page of rules:

```json
{
  "data": [{ "id": "fdrl_...", "name": "gha-deploy", "...": "..." }],
  "next_page": "..."
}
```

Sending that value as the `page` query parameter fetches the following page.

**Archive.** A soft delete for service accounts, issuers and rules. Repeating it on an archived resource succeeds. An issuer or service account that a live rule references returns `400` until the rule is archived.